To add the beta SDK client for Claude Platform on AWS to a project, run the install command for your language. Ruby projects run `gem install anthropic aws-sdk-core`, and PHP projects run `composer require anthropic-ai/sdk aws/aws-sdk-php`. In Go the command is `go get github.com/anthropics/anthropic-sdk-go/v2/aws`, and in C# it is `dotnet add package Anthropic.Aws`. TypeScript uses `npm install @anthropic-ai/aws-sdk`, while Python takes the `aws` extra through `pip install -U "anthropic[aws]"`.